A travel-expense product replaces its signing keys once a year as routine maintenance. The operator wants to swap the key that signs its agents' tokens without any gateway rejecting calls on the day of the change.

For a planned change of the agent identity signing key on self-hosted Claude Managed Agents, timing matters at both ends. Receivers, the MCP servers or gateways that check tokens against your published public keys, need the new key before they see tokens signed with it. They also need the old key for as long as its tokens are valid.

1. Publish the new key.
2. Wait until every receiver has it, and only then have your servers sign with it.
3. Keep the old key published until its tokens expire. The `published_key_files` setting is the one to use for this.

A leaked key follows different, immediate rules.